**Is the date in a Claude API beta name an expiry date?**

*Our service sends `anthropic-beta: context-management-2025-06-27` to the Claude API. A teammate read the date as the day the beta shuts off. Is that right?*

No. In a Claude API beta name of the form `feature-name-YYYY-MM-DD`, the date tells you when the beta was released. For `context-management-2025-06-27`, the context editing beta, the suffix marks a release on June 27, 2025. The date is a fixed part of the name, so keep sending the string in the `anthropic-beta` header exactly as documented. Beta features are experimental and can be deprecated or removed, but the suffix is a release date and not an expiry date. Check the release notes for updates to a beta.